Lukas, an analyst at a fitness app company, is due to brief his team on the past month of online talk about the product. He has little time and wants a short account of what moved and which discussions mattered most.

The Brand24 app for Claude has a suggested request for this: "Summarize my project from the last 30 days." The project in that sentence is one of the user's Brand24 projects, which power the app's answers. According to the Brand24 listing in the Claude marketplace, the request returns a concise overview of four things: key trends, spikes in mentions, sentiment changes and the most important discussions. Lukas types the sentence into a conversation with Claude, and the overview is based on his Brand24 data, with no report to export first.